A contracts team that wants a firm line on AI/ML training can insist that "anonymized" be tied to a named standard such as GDPR Recital 26 or HIPAA Safe Harbor, demand a competitive-isolation commitment from a vendor that serves competitors, and reject training rights granted implicitly through an incorporated privacy policy if that policy can be changed unilaterally. These are among the stricter choices, listed alongside looser ones such as "don't care", in the cold-start interview of the commercial-legal plugin in Anthropic's claude-for-legal repository.